`transform_schema()` is a function in the `anthropic` Python package that prepares a schema for structured outputs. It moves constraints that the Claude API doesn't support into field descriptions. Its input can be a raw JSON schema or a Pydantic model. Where `client.messages.parse()` sends the schema, `transform_schema()` only returns the transformed version, which leaves room to edit it before making the request.

```python
from anthropic import transform_schema

schema = transform_schema(raw_schema)
```